Raising effort to `high` or `xhigh` is the recommended response when Claude Opus 4.8 reasons shallowly on complex problems, and it is preferred over prompting around the issue. Effort is the parameter that trades token spend for intelligence. The same order applies to hard workloads that under-think at `medium`: increase effort first, and prompt directly for more thinking if finer control is needed.